A compliance counsel at a lending company once subscribed to every agency alert she could find, and within a month she stopped opening them. She wants a monitor that separates what needs her today from what can wait.

The regulatory-legal plugin in Anthropic's claude-for-legal GitHub repository handles this in Part 2 of its setup skill, `/regulatory-legal:cold-start-interview`. The skill calls this part "the key question" and allots it 3-4 minutes. It sets her materiality threshold, the filter that decides whether a new regulatory development shows up immediately, in the weekly digest, or not at all. The threshold feeds `/regulatory-legal:reg-feed-watcher` and the `reg-change-monitor` agent, so her answers shape what both of them surface. The skill warns about exactly her earlier problem: wrong calibration means "noisy digests you stop reading."